Every Monday, a junior recruiter posts the same request to Claude in the hiring team's Slack channel. He assumes that automating it needs an administrator.

It doesn't. In Claude Tag, any member of a channel can create, list, or disable a scheduled job in that channel. Scheduled jobs run with the channel's credentials, so a member who creates one can't reach anything the channel itself can't. If the channel has no credential for the applicant system, his Monday job won't gain access to it.

Two other actions are open to him as an ordinary member. He can write channel memory, and he can remove Claude from the channel with this command, unless the Slack admin restricts it:

```
/remove
```

Owners and channel managers can also write memory and manage scheduled jobs, and they do so in the channel.